When leaving an editable file in `system` or the opening message is unacceptable because Claude reads it there as an instruction, a running conversation can relocate it and give up its earlier reasoning. Moving the text is an edit that invalidates that reasoning, so all previous `thinking` and `redacted_thinking` blocks are deleted along with it, a single time and between tool rounds. Logged so that later turns do not resend the deleted blocks, this step is called a recorded strip.